**What single change helps a Claude API ticket classifier most, and at what point does it stop being practical?**

Examples are the most effective way to improve performance. Two situations strain a single prompt, though.

The first is class growth. As the number of categories rises, so does the number of examples required, and the prompt can become unwieldy. The second is variability: when support requests differ widely from one another, it's hard to include enough examples to cover them.

Each has its own workaround. With 20+ intent categories, consider a hierarchy of classifiers arranged as a tree. With highly variable tickets, consider a vector database that retrieves the most relevant examples for each query by similarity search.